Java developers who want `web_fetch` to differ from the other built-in tools of a Claude Managed Agents agent work in two steps. First, build an object of the tool's own config class, `BetaManagedAgentsWebFetchToolConfigParams`, from `builder()` to `build()`. Second, hand that object to the agent toolset as an entry in `configs`, its list of per-tool overrides. The Java SDK method for the second step is `.addConfig(...)`, shown with the settings elided:

```java
.addConfig(BetaManagedAgentsWebFetchToolConfigParams.builder()...build())
```